**Five assumptions to drop when integrating Claude Platform OAuth**

Developers who arrive with OAuth experience can guess wrong about these details of Claude Platform OAuth, which is in beta.

**"My app signs its own client assertion."** It doesn't. `auth.claude.com` uses a variation of `private_key_jwt` (RFC 7523) where your identity provider creates and signs the JWT that authenticates the app. Verification relies on the keys registered for that issuer together with your app's settings.

**"The audience is the endpoint I'm calling."** An `aud` of `https://auth.claude.com/v1/oauth/token` is wrong, and so is your client ID. Supply exactly one value: the **Expected audience** shown on the app's **Client authentication** tab, such as `https://auth.claude.com`.

**"Credentials can travel in a Basic header or the URL."** Put them in the request body, as JSON or as `application/x-www-form-urlencoded`, with a matching `Content-Type`. Credentials in a query string are rejected. An HTTP Basic `Authorization` header is never read for credentials, and its presence can lead the pushed authorization request (PAR) endpoint to refuse the call, so turn it off.

**"Each end user approves for themselves."** The PAR request sets `connection_type` to `organization_shared`, under which an administrator grants approval on behalf of a whole organization. It also sets `connection_auth_target` to `platform`, which routes the connection's requests to whoever owns the OAuth app. The customer is represented by `user_profile_id`, the ID of a non-archived user profile in your own organization.

**"The callback's issuer is the host that redirected me."** The redirect from `auth.claude.com` delivers `code`, `state` and `iss`, yet `iss` is `https://identity.anthropic.com/users`. Require it to be present and equal to that string, confirm that `state` equals what you sent, and exchange `code` at the token endpoint.